The top-level `created_at` field of an `external_key.*` or `external_storage.*` event is a send time. In Claude API organization webhooks (beta), it holds the moment Anthropic first tried to send the event. It doesn't tell you when a customer-managed encryption key failed or recovered, or when the daily check of a customer-owned storage bucket ran. The value can include fractional seconds:

```json
"created_at": "2026-11-20T09:14:07.482913Z"
```